Reviewing token templates at a construction firm, an administrator notices that one template stamps the same audience values on everything. Staff get them when they sign in to the agent platform, and agents would get them when calling the site-plans tool server.

This overlap is dangerous when one OAuth authorization server has two jobs for a self-hosted Claude Managed Agents deployment: issuing its single sign-on tokens, and accepting its workload authorization grants (the signed JWTs that the deployment trades for agents' access tokens). An agent's token ends up at the MCP server. If it carries an audience that is used for single sign-on, that MCP server could call the deployment's API.

The administrator gets the `audiences` of the deployment's `auth.issuers` entry and keeps those values out of agents' tokens. Each agent token instead has an audience that only the MCP server in `resource` accepts.